**Reference: the 24 tools of the monday.com connector for Claude**

The monday.com listing in the Claude marketplace names 24 tools for the monday.com AI Connector, which gives agents and AI assistants access to monday.com project management and CRM (customer relationship management). Sorted by what their names indicate, the tools fall into four groups.

*Creating and changing work (8 tools)*

- `create_items_and_tasks`
- `create_boards_and_projects`
- `create_workflows_and_approvals`
- `create_dashboards_and_portfolios`
- `create_forms_and_intake`
- `create_notifications_and_updates`
- `create_update`
- `update_items_owners_and_status`

*Reading and finding information (8 tools)*

- `get_board_items`
- `get_board_and_project_status_insights`
- `get_updates`
- `list_users_and_teams`
- `list_automations`
- `get_user_context`
- `search`
- `get_monday_knowledge`

*Workspaces, folders, objects and agents (5 tools)*

- `create_workspace`
- `list_workspaces`
- `create_folder`
- `move_object`
- `manage_agent`

*Hyphenated names (3 tools)*

- `create-sequence`
- `get-timeline-items`
- `create-timeline-item`

Spelling varies across the set. Twenty of the names join their words with underscores, `search` is a single word, and three use hyphens: `create-sequence`, `get-timeline-items` and `create-timeline-item`. Some names also resemble one another while belonging to separate tools. The connector has both `create_update` and `create_notifications_and_updates`, and `get_updates` is a third, distinct tool on the reading side. In the same way, `create_workspace` is paired with `list_workspaces`, and `create-timeline-item` with `get-timeline-items`, so that each pair has one singular name for creating and one plural name for retrieving.